After a change to its encryption-key setup, a semiconductor design house sees its transcript summarizer stall. The queue still fills with new laptop sessions, but every attempt to read one returns 503. The developer's error handler marks those sessions as gone and removes them from the queue.

The handler draws the wrong conclusion. The summarizer reads local session transcripts, meaning sessions on users' machines, through the Compliance API on Claude Platform for Claude Enterprise. When an organization's customer-managed encryption key cannot currently be used, requests for local session transcript content return 503 Service Unavailable. Session metadata is still listed, which explains why the queue keeps growing.

A working listing combined with 503 on content is a reason to check whether the key is usable. The handler should keep the affected sessions queued and pass the problem to whoever manages the key.